A privacy-first approach had to be weighed against AI's potential when AI capabilities were embedded across a DevSecOps platform whose value proposition centers on security and speed. That was the challenge facing GitLab, according to Anthropic's customer story about the company. GitLab's platform helps companies manage the whole software development lifecycle, and GitLab uses Claude for its AI-powered features.